**Is my model on the list for refusal credits?**

A team running `claude-sonnet-5-5` or `claude-sonnet-5-6` is covered, and so is one on `claude-opus-5`, `claude-opus-5-5` or `claude-opus-5-6`. Mythos coverage consists of `claude-mythos-5-1` and `claude-mythos-5-2`, while Fable is represented by `claude-fable-5`, `claude-fable-5-1` and `claude-fable-5-2`. These ten IDs make up the supported models for fallback credit, the Claude Platform beta in which a refusal's token is redeemed on a retry, enabled with `fallback-credit-2026-07-01`.